A geneticist starting from genome-wide association study (GWAS) hits for type 2 diabetes may want to reach a biological mechanism. The route begins with disease-associated variants in the GWAS Catalog. Ensembl and NCBI databases then link the SNPs to genes, Gene Ontology provides functional annotations, GTEx shows tissue-specific gene expression, and KEGG and Reactome reveal the pathways involved. Claude can be asked to carry out this variant-to-gene-to-pathway workflow through the ToolUniverse integration, which is installed as a desktop extension in the Claude Desktop App.